**Overwriting an old result instead of appending**

Suppose code goes back and rewrites an earlier tool result, and Claude has since produced a response containing a thinking block. Or suppose that, following a compaction summary, it removes or modifies a call that was unfinished at the summary, or the last result that call had before it. With async tools on the Claude Messages API, either change can fail the preserved thinking prefix check. No single consequence applies, since what follows a failure varies by model.